"Someone deleted our CI identity," a developer at a crossword-puzzle app tells her team after the API reports the service account as not found. Nobody had touched it. She had run Terraform under her everyday login.

With the Anthropic Terraform provider on the Claude API, "not found" can signal a permission gap. The API gives that answer for service accounts, workspace service accounts and federation resources when a federation profile or login lacks `org:admin`. It answers the same way when a login holds `org:admin` but its person is no longer an organization admin. An API key gets a clear refusal instead.

When Terraform already manages such resources, it can't tell whether they still exist. `terraform plan`, `terraform apply` and `terraform destroy` stop with an error such as "Cannot tell whether the resource exists" and keep the resources in state. She should rerun with an `org:admin` credential.